**A `command`-sourced plugin won't install or update**

Some Claude Code plugins are produced by running a command that their marketplace declares. An organization can forbid running such commands. You then see `Command-sourced plugins are disabled by your organization's managed settings`, along with `The plugin was not installed or updated and its command was not run.` The question for your administrator is whether a permitted source type could be used to publish the plugin. The managed setting for this is `disableCommandPluginSources`; when it is unset, `allowManagedHooksOnly` alone produces the same refusal.